**`supportedVersions`**

`supportedVersions` is a required string array in `DiscoverResult`, the object a Model Context Protocol (MCP) server returns for `server/discover` in specification version 2026-07-28. It lists the MCP protocol versions that the server supports. After reading it, the client should choose one version from the list and use that version in subsequent requests. A server supporting only the 2026-07-28 version reports:

```json
"supportedVersions": ["2026-07-28"]
```